# Annotated terminal session: one flagged message, start to finish

This session runs on an analyst's own computer on Claude Platform. It uses the beta Safety Cases API to read a message that a Safety Case (a case that Anthropic sends for review) lists under `transcripts`. The analyst holds the admin role in the Claude Console organization.

```bash
unset ANTHROPIC_API_KEY ANTHROPIC_AUTH_TOKEN
```

The CLI and the SDK take their token from the sign-in, but these two variables override it. Any other overriding variable has to be unset as well.

```bash
ant auth login --profile flagged-messages --scope flagged_messages:read
```

CLI sign-in is the method for a person's own computer. A workload would instead use a Workload Identity Federation rule with the same scope. From this point, `flagged-messages` is the active profile for every client on the machine. Its token does nothing but read flagged messages, so any other request that uses it fails.

The analyst then runs this Python script:

```python
import anthropic

client = anthropic.Anthropic()

item = client.beta.compliance.review.items.retrieve("msg_01XFDUDYJgAACzvnptvVoYEL")

print(item.to_json())
```

The client gets no key argument, because it picks up the token from the sign-in. The argument to `retrieve` is an `item_id` copied from the Safety Case's `transcripts` list.

```bash
ant auth logout --profile flagged-messages
```

Logging out is the first half of the cleanup. The second half is switching back to the CLI profile that was active before. On a computer that has no other profile, the closing command is different:

```bash
ant auth logout --all
```